To make a long cover-letter draft appear gradually, a job-search site's developer split it into four separate requests to the Claude API, one per paragraph, and displayed each as it returned. The approach is clumsy, and users still watch a blank box until the first paragraph is finished.

Streaming is the feature built for this. It lets the model start sending its response before the full output is complete. The Messages API streams responses incrementally with server-sent events, so the reply reaches the application piece by piece instead of all at once. The developer can make a single request, process the output as it arrives, and update the page in real time.

This can significantly improve perceived responsiveness. The metric to watch is time to first token (TTFT), the time from sending the prompt until the model generates the first token of its response.